**Q: What exactly are suppliers told to send back when I use `supplier-quote-request` in Claude for Manufacturing?**

Step 6 of this skill in Anthropic's plugin sets a response due date and a mandated bid structure, meaning a required format for every supplier's reply. The structure asks for:

- unit price at each quantity separately
- tooling priced separately
- tooling ownership
- lead time split into first article and production
- minimum order quantity
- currency
- validity period
- exclusions listed rather than implied

The lead time here is the supplier's own quoted figure, distinct from the buyer's delivery requirements stated in Step 3. Claude is directed to the skill's `reference/bid-comparability.md` file for this step.